**`SendMessage` and permission prompts in Claude Code**

`SendMessage` is the tool that Claude Code agents use to send messages to one another. A teammate in an agent team can send one, and so can another Claude Code session that you run yourself. Such a message carries information, but it can't answer a permission prompt on your behalf. Agent teams, in which a lead session coordinates teammate sessions, are experimental and disabled by default until you set `CLAUDE_CODE_EXPERIMENTAL_AGENT_TEAMS=1`.